**Before and after: improving a `get_weather` tool**

A minimal agent in Claude Managed Agents (beta, header `managed-agents-2026-04-01`) can have a single custom tool and no built-in tools. In the Python SDK, with `client` as the SDK client:

```python
agent = client.beta.agents.create(
    name="Weather Agent",
    model="claude-opus-5-6",
    tools=[
        {
            "type": "custom",
            "name": "get_weather",
            "description": "Get current weather for a location",
            "input_schema": {
                "type": "object",
                "properties": {
                    "location": {"type": "string", "description": "City name"},
                },
                "required": ["location"],
            },
        },
    ],
)
```

The entry has the four parts of a custom tool: `"type": "custom"`, `name`, `description` and `input_schema`. It works, but the description is one short phrase.

**A fuller description.** Extremely detailed descriptions influence tool performance far more than anything else. The target is three to four sentences, longer for complex tools, covering purpose, when to use and avoid the tool, parameter meanings and effects, and caveats. For a backend that reports only present conditions:

```python
description = (
    "Get the current weather for one city. "
    "Use it for conditions right now, and do not use it for forecasts. "
    "The location parameter is a city name and selects which city is looked up. "
    "Each call covers a single city."
)
```

**A leaner result.** Claude never executes `get_weather`. It emits a structured request during the session, the application performs the lookup, and the application returns the result to the session. The developer therefore controls the response. It should hold only the fields Claude needs to decide what to do next, and should identify the city by something stable and meaningful, such as a slug or UUID, instead of an opaque internal reference. Forwarding a bloated payload wastes context and makes the useful values harder to pick out.